**A missing share is not worth another bill**

An eval-based latency search on a Claude API workload may end before some kept change has been removed to measure its share of the gain. No money is spent just to fill that gap: the change's own measured ratio is shown and clearly labeled. The other kept changes have their shares listed under each result. Around them is a side-by-side view of both results, their ties and the baseline, covering full-pass count, cost per task, quality, any second wait and seconds at the chosen percentile. That view is the hand-over.